# Slide Anatomy: The `/one-pager` Strip Profile

Anthropic's Investment Banking plugin (GitHub repository anthropics/financial-services) has a `/one-pager` command that produces a strip profile, a single-slide company profile. The command's layout template can be read from top to bottom.

**Canvas.** The slide measures 10" x 7.5", a 4:3 aspect ratio. The company's brand colors are applied, and section headers get accent bars.

**Header.** The company name and its ticker run across the top, with a logo alongside.

**Top-left: Company Overview.** Bullets cover headquarters, founding, employees, the CEO and CFO, market cap and industry.

**Top-right: Business & Positioning.** This quadrant is also bulleted. It describes the core business, key products or services, competitive positioning and growth drivers.

**Bottom-left: Key Financials.** Here the content is a table rather than bullets. Its rows are revenue, EBITDA (earnings before interest, taxes, depreciation and amortization), margin, and EV/EBITDA, which is enterprise value divided by EBITDA. Two fiscal-year columns hold the figures. The template labels them FY24 and FY25E, the second being an estimate.

**Bottom-right: a choice of content.** The fourth quadrant holds either a stock chart together with shareholders, or recent news. The layout template illustrates the first option under the heading "Stock Performance / Ownership": a one-year stock chart above a list of top shareholders, each with a percentage.

**Footer.** A line citing sources closes the slide. In the template it reads "Source: Company filings, FactSet".